**I tried Claude Code's context usage bar example, and at 47% it only fills four blocks. Shouldn't it round up to five?**

Four is correct, because the example rounds down. The bar is 10 characters wide, and the number of filled blocks (▓) is the percentage × 10 / 100, with any remainder dropped. At 47%, that's 4.7, so you see four filled blocks and six empty ones (░). The percentage comes from `context_window.used_percentage` in the JSON that Claude Code passes to the status line script. The line shows the model name, the bar, and then the number. The key lines in the Bash version:

```bash
BAR_WIDTH=10
FILLED=$((PCT * BAR_WIDTH / 100))
EMPTY=$((BAR_WIDTH - FILLED))
echo "[$MODEL] $BAR $PCT%"
```